**Q: I keep most of my life in Apple's built-in apps on my Mac. Someone mentioned a plugin called Outliner that lets Claude see them. What does it actually cover, and what does it run on?**

Outliner is a plugin listed in the Claude marketplace. Its listing names six Apple apps that it brings into Claude: Notes, Reminders, Calendar, Contacts, Messages and Mail. The link runs through Outliner Pro on your Mac, so Outliner Pro is the piece that sits between Claude and those apps. In the listing's own words, the plugin offers "Your Apple Notes, Reminders, Calendar, Contacts, Messages and Mail in Claude, through Outliner Pro on your Mac."